**Can the Compliance API remove a single file rather than a whole chat? Reversible?**

It can remove a single file, and the removal is not reversible. Anthropic's Compliance API has a Delete file endpoint that targets one specific file by its `claude_file_id`:

```
DELETE /v1/compliance/apps/chats/files/{claude_file_id}
```

The deletion is permanent. This is a destructive operation, and it cannot be undone once made. For comparison, Delete chat, at `DELETE /v1/compliance/apps/chats/{claude_chat_id}`, is wider in scope, since it permanently removes the chat together with all associated messages and files.